**One of my attestations has a trash icon and no actions menu. Is my UI different from everyone else's?**

That's a normal variation on the Security posture page in claude.ai. Usually, **Clear attestation** sits in the actions menu at the end of the attestation's line in the control's details. Some attestations show a button with a trash icon in place of the menu. An attestation that has ended on an automatic control or an information-only control is one example.

Any member who can attest on the page can clear an attestation, and the page asks for confirmation. Before confirming, know that clearing permanently deletes the attestation's comment, including one you cannot see, ends an attestation still in effect, and may leave no way to attest on the control again.